An unmanaged context window, meaning one where an agent on the Claude API uses no compaction or tool-result clearing, keeps everything that enters it. A document read in an early turn stays present, but later tool results, reasoning and notes stack up until it sits behind hundreds of thousands of tokens. Since nothing removes it, the document competes with all that material for the model's attention. The Claude Cookbook illustrates this on a 1M-token window, available with Claude Sonnet 4.6 and Claude Opus 4.6.